**The moment to collect the final result**

An application asks an agent to process hundreds of documents through dynamic workflows in Claude Managed Agents (beta) and needs to know when to report completion. It must be sure of two things: no workflow run remains open, and the agent has read the ending notice that the server sends after a run. Both are settled by the earliest `session.status_idle` with `stop_reason` `end_turn` seen while zero runs are open, since that idle cannot precede the reading. If the application caused the idle itself, say by interrupting, it is disregarded.